A mod is a Claude Code plugin that registers hooks as JavaScript functions. Claude Code calls those functions inside its own process, and they can both act on events and draw in the interface. Mods do not displace the regular kinds of hook: user-defined shell commands, HTTP endpoints, MCP tool calls, LLM prompts and subagents that run at lifecycle points all keep working alongside them.